**Design note: capacity planning for a fast mode rollout on Claude Opus 5.5**

*Context.* A team plans to turn on fast mode, which speeds up Claude's output generation, for a Messages API service and a Managed Agents agent, both on Claude Opus 5.5. The service will set `speed: "fast"` on each request. The agent will have `speed: "fast"` set on its model object.

*Access.* Claude Opus 5.5, like Claude Fable 5.2 and Claude Mythos 5.2, has a default fast mode rate limit in the Start, Build and Scale usage tiers, so nobody has to request access. If the organization is still in the Evaluation tier, it must first move to Start, Build or Scale.

*Budget.* Fast traffic counts against a dedicated limit, not the standard one. Going over it produces a `429` whose `retry-after` header indicates when capacity is available. Splitting work between Claude Opus 5.5 and Claude Opus 5.6 adds no headroom, because on platforms where both have fast mode they draw on a single limit. For any deployment on Claude Models on Google Cloud (Google managed), Google Cloud controls rate limits and quotas.

*Rollout pace.* The plan raises traffic in stages. Fast mode's ramp limits can trigger a `429` after a sudden surge even when usage is under the rate limit.

*Monitoring.* The service logs six headers: `anthropic-fast-input-tokens-limit`, `anthropic-fast-input-tokens-remaining`, `anthropic-fast-input-tokens-reset`, `anthropic-fast-output-tokens-limit`, `anthropic-fast-output-tokens-remaining` and `anthropic-fast-output-tokens-reset`. They give the per-minute ceiling, the tokens left and the reset time. The team checks its limits on the Claude Console's Rate limits page before launch.